Once a session's container or pod has ended on self-hosted Claude Managed Agents, copying files directly from it is no longer an option, because that method needs a running container or pod. The remaining way to the `/workspace` files is a read-only mount of the session's volume. Kubernetes operators look for the sandbox name after the prefix `workspace-`, giving `workspace-<sandbox-name>`. Docker Compose operators combine the project name and the session ID as `<project>-ws-<session-id>`.